**An error-free poll is not proof of a complete export**

Every activity poll of Claude Enterprise remote sessions can succeed while something still slips by. Occasionally the Claude Compliance API stores a session's activity time late or not at all, and a deleted session or a new status never moves that time. Retrieving a transcript works regardless of it. The remedy is to list all sessions periodically in the default order, `order_by=created_at`. That same full listing also starts an export and restarts one after more than 30 days without polling by `updated_at`.